Discipline is what eval hill-climbing (`/claude-api hillclimb`) depends on, because the loop itself is simple: run a fixed eval on a Claude-powered app, read failures, edit the codebase, rerun. Two of the habits involved concern bookkeeping. One is knowing which change produced which effect on the score. The other is maintaining a clean record of what has been tried. Reading real transcripts and not tuning on the scored cases complete the list.